Reading the refusal category before the response body is one of several follow-up tasks for a team upgrading from `claude-mythos-5-1`. When a Messages API response ends with `stop_reason: "refusal"`, code should look at `stop_details.category` ahead of the content. Old cost and latency baselines need new measurements, effort levels need another sweep, and inherited system prompts, skills and instructions need a review. These tasks accompany the new model ID for Claude Mythos 5.2, which is open only to verified organizations. In Python, the updated line is:

```python
model = "claude-mythos-5-2"
```